A document that Claude was supposed to produce may be missing from the place where the user looks after a Cowork task. Rereading what Claude said on finishing the task helps, since that is where Claude specifies the output location. It is also worth verifying that Claude received suitable access to files, meaning the file access permissions the user grants. Both checks apply to Claude Cowork in the legacy setup, where the message box lists **Chat** and **Cowork** as distinct options.